An IT administrator at a shipping firm keeps a spreadsheet of the add-ons that staff use with Claude. A team has asked for a weather add-on, and she needs to record how many tools it brings and how to recognize them among the others.

For the Vaisala Xweather plugin in the Claude marketplace, both answers are short. The listing shows 21 tools, and every one has a name that begins with the prefix `xweather_get_`. The remainder of each name indicates the subject, as in these three:

```
xweather_get_current_weather
xweather_get_forecast_hail_threats
xweather_get_raster_maps
```

Because the prefix is shared across the whole set, she can enter 21 as the count and `xweather_get_` as the pattern in her spreadsheet. The listing describes the plugin as providing access to real-time, forecast and historical weather intelligence for analysis and planning.